Approximately 5,000 hours, equal to 625 working days, were saved when an accounting team at Alter Domus ran a "Look-up" process over 4,000 GAAP statements using a review agent it had built. Anthropic's case study gives this as an example of the specialist assistants that Alter Domus teams create for their own processes and share, which numbered 1,575 when it was written. They are built inside DomusAI, the company's internal AI assistant built with Claude.